A membership manager at a gym chain lets an agent use every customer-record tool freely, except that she wants to see deletions first.

Her developer uses the TypeScript Agent SDK (v0.3.301 or later, with Claude Code v2.1.301 or later). The wildcard `allowedTools: ["mcp__records__*"]` pre-approves the in-process MCP server's tools, yet a policy entry `{ name: "delete_record", permission_policy: "always_ask" as const }` still sends that call to the `canUseTool` callback as `mcp__records__delete_record`.

In `auto` mode, the auto mode classifier could approve the call first. An annotation makes it reach the callback anyway:

```typescript
const deleteRecord = tool(
  "delete_record",
  "Delete a customer record by ID",
  { id: z.string() },
  async ({ id }) => ({ content: [{ type: "text", text: `Deleted record ${id}` }] }),
  { annotations: { destructiveHint: true } }
);
```

Exceptions remain. A mod in a loaded plugin can approve the call, `dontAsk` mode denies it unless a mod approved it, and `plan` or `bypassPermissions` mode can approve it before the callback.